A valid cost-log row in Anthropic's Claude Code Migration Kit looks exactly like this, though the step number and values vary:

```
3	2026-06-11T14:02Z	21	2035336	35	claude-sonnet-4-6
```

The six tab-separated fields are `step`, `timestamp`, `wall_clock_min`, `tokens`, `subagents` and `model`, with no `key=` prefixes, and `unknown` fills in for any value that is unavailable. Claude adds one such timestamped line to `migration/cost-log.tsv`, first creating the file with its header if it does not exist, when running `prompts/06-post-parity.md`, the post-parity burndown prompt.